Once a self-hosted Claude Managed Agents server has sent an agent token, that token stays valid until the time in its `exp` claim. How far `exp` lies after `iat` is configurable within a range that starts at `limits.mcp_call_timeout` plus `1m` and ends at `15m`. Left alone, the interval is `5m`. The setting that controls it is `agent_identity.token_lifetime`, and its environment variable is `CMA_AGENT_IDENTITY__TOKEN_LIFETIME`.